Once a Code-with-Claude Makers Cardputer has been flashed and its apps installed, the user is due an explanation and a question from Claude: how to launch Claude Buddy, and what they would like to build next. The reference for the iterating that follows is the `cardputer-buddy` skill, which the plugin's README lists for work on apps after onboarding (push, tail, REPL). These closing instructions form the last step of `/maker-setup`, the slash command in the cwc-makers plugin of anthropics/claude-plugins-official.